**Q: Some of our Claude OpenTelemetry spans have no message content, and on others it looks cut off. Is our exporter dropping data? I thought API spans always held everything.**

They don't. Three rules govern content on these spans:

- Attributes tagged Content appear only on spans with Full content. This holds for spans from the Anthropic SDK and from the Claude API alike.
- Oversized content gets shortened. The SDK and the API both trim it to fit the content limits and mark the span by setting `anthropic.content.truncated` to `true`, so check that attribute when text looks cut off.
- When Anthropic's safeguards withhold content from a response, the Claude API's spans leave that content out too.